**Speeding up the channel without touching its threads**

Renata administers a busy IT help channel in Slack, where Claude replies to top-level questions. On a launch day she wants those replies quicker, while ongoing threads stay as they are.

In Claude Tag (Claude working in Slack), each thread has its own session, and some channels have one more: the channel's own session, which Claude works from outside any thread. Sending `@Claude !fast` at the channel's top level turns on fast mode (faster output at a higher cost per token) for that channel session. Thread sessions keep their speed.

Turning it off takes some care. Claude's confirmation appears as a reply under Renata's command, which makes that reply thread a tempting place to answer. It is the wrong place. She posts this as a new top-level message in the channel:

```text
@Claude !fast off
```